**Codename goose at Block, Stage by Stage**

Anthropic's case study on Block, the financial services company behind Square and Cash App, traces how its open source AI agent, codename goose, changed purpose over time. The stages below follow that account.

**Stage 1: A team's coding tool.** Block's first version of goose was an AI coding assistant. "goose started as a simple tool to help my team write better code. It began as a basic feedback loop," said Bradley Axen, Principal Data and Machine Learning Engineer.

**Stage 2: A more capable agent.** Block soon realized that the tool's potential reached far beyond software development. It also grew stronger at its original job. Axen said that "90% of my lines of code are now written by goose," and gave two reasons: he wants to use the tools he is building, and the tool had become that effective.

**Stage 3: Rapid internal spread.** With Claude on Databricks as the default model, Block reported that goose adoption doubled in one month. Engagement climbed 40-50% weekly as employees discovered new ways to use it.

**Stage 4: Preparing for customers.** At the time of the case study, Block's focus was still internal productivity, but it was developing customer-facing AI products. Some agentic products already existed in its ecosystem, and Block was putting quality ahead of wider deployment. The internal rollout of goose doubled as a testing ground for the infrastructure and design principles of its next generation of customer offerings. Axen described the direction this way: "The big opportunity is having an LLM translate someone's intent into actions on our systems."